**Q: `mcpWriteToolsAlwaysAllowEnabled`: does it cover local Code sessions or not?**

For most tools, it doesn't. In Claude Desktop on 3P, the configuration key `mcpWriteToolsAlwaysAllowEnabled` has no effect on most tools in local Code sessions. The exception depends on the app version: in Claude Desktop 20.12914.0 or later, the key applies in local Code sessions to the write tools of the built-in Microsoft 365 connector.

A different key, `mcpPersistentAlwaysAllowEnabled`, does apply to Code sessions. When an administrator sets that one to `false`, the approval prompt for an MCP tool offers **Allow for this session** instead of **Always allow**.